**Q: We acquired a company whose staff keep their old email domain. Anything to watch for if we want their account deletions and sign-outs in the Compliance API Activity Feed?**

Two things. First, the domain has to be verified. After November 13, 2026, the Activity Feed recorded activities that belong to a member's account, such as sign-outs, account deletions, and sign-ins by email link or social login, only for members whose email address is on a domain verified by the parent organization. Recording them for members on other domains required verifying those domains.

Second, verifying a domain can affect SSO (single sign-on). Check how it would affect your SSO setup before you verify the acquired company's domain.